Halfway through a task, Owen notices that Claude Code is editing the old payment module, which his team retired last month. His habit has been to let a wrong attempt run to the end, throw away the result and start over with a longer prompt.

Waiting is unnecessary, because the user is part of Claude Code's agentic loop, the repeating cycle in which Claude gathers context, takes action and verifies results. Owen can interrupt at any point in that cycle. An interruption lets him steer Claude in a different direction, provide additional context or ask for a different approach.

Here he interrupts as soon as he sees the wrong file and supplies the missing context: "That module is retired. The live payment code is in the checkout folder, so make the change there."